The `ant` CLI offers the recommended route for managing agents and environments in Claude Managed Agents. An agent is the versioned configuration that sessions reference, and an environment is the template for container provisioning. Each is written as a file, kept under version control, and synced with one command, run either by hand or from CI:

```
ant apply
```